**Cleaning up a Skill folder with vague paths**

An Agent Skill containing `doc2.md`, `docs/file1.md` and `docs/file2.md` gives Claude no hint of what each file holds. Renaming fixes this: validation rules go in `form_validation_rules.md`, and material split by business area becomes `reference/finance.md` and `reference/sales.md`. Any backslashes in the Skill's paths are replaced with forward slashes. The result follows the three rules for discoverable Skill files, which are descriptive names, directories grouped by domain or feature, and forward-slash paths.